**The `calling_plans` path for Zoom Phone common areas**

`/phone/common_areas/{commonAreaId}/calling_plans` is where the Zoom Phone API attaches calling plans to a common area. A POST on this path assigns calling plans. To unassign a plan, the client adds a `{type}` segment and sends DELETE, so the plan to remove is identified by its type. The Zoom plugin's Phone reference in Anthropic's knowledge-work-plugins repository names the two operations as follows:

```
POST   /phone/common_areas/{commonAreaId}/calling_plans         assignCallingPlansToCommonArea
DELETE /phone/common_areas/{commonAreaId}/calling_plans/{type}  unassignCallingPlansFromCommonArea
```